An operations engineer who handles outages wants hands-on practice making an AI agent that looks into incidents, and she would rather finish with something that runs than with a set of slides. "Ship your first Managed Agent" is a Code with Claude session built around that goal. Its participants build and ship a working incident-investigator agent on Anthropic's Managed Agents platform. The fit with her job is direct, because incident investigation is the very task the session's agent is made for. The build takes six functions, and along the way she would define an Agent, an Environment and a Session, stream events, and wire up custom tools. According to the session description, she would leave with a running agent.